An External Storage ID takes one of two forms. It normally begins with `estrg_`, but through Claude Platform on AWS, storage with a `provider_config.type` of `aws` is identified by its bucket ARN, with `<partition>` standing for the partition of the bucket's region:

```
arn:<partition>:s3:::<bucket_name>
```

The `anthropic_beta_workspaces` data source of the Anthropic Terraform provider exposes this ID in the `external` block of `safeguards_storage` and in the `external` block of `transcripts_storage`. In both places it is the read-only string `external_storage_id`.